An engineering manager at a freight company is planning a sprint. One developer proposes spending extra days building automated scoring for the Claude prompt that extracts delivery details from emails. The manager asks why a few manual checks wouldn't do.

The proposal describes an evaluation pipeline: the prompt is run through automated testing that scores it, and the team then iterates on the prompt based on objective data. The trade-off is real. This route requires more work and cost upfront than trying the prompt by hand once or a few times. In return, it gives much more confidence in the prompt's reliability.

Because dispatchers will depend on the extracted details every day, the manager budgets the time. The team scores the current prompt first, then revises it according to what the scores show.